Because Claude for Outlook works out a model's family and version from the text of its ID, serving a supported model under a custom name may not be enough. An IT team that wants its own naming on an LLM gateway with `gateway_api_format: anthropic` keeps the full Anthropic model ID of the routed model inside the name, with a hyphenated version. A prefix works, as in `prod-claude-opus-4-8`, and so does a suffix, as in `claude-sonnet-5-eu`. A gateway alias that drops the family or the version isn't accepted.